**Q: Claude.ai's analysis tool runs JavaScript, correct?**

Yes. The analysis tool is a feature that lets Claude write JavaScript code and run it directly in Claude.ai. Anthropic presented it in a post called "Introducing the analysis tool in Claude.ai." According to Anthropic, having Claude both write and execute the code enables "precise data analysis and real-time insights with mathematically accurate results." That description of precision and accuracy is Anthropic's own claim about the tool. Anthropic lists the post among its data and analytics resources, which cover exploring, analyzing, and visualizing data with Claude.